Where a PDF lives, how big it is, and how often it is needed decide how to send it to Claude, within what the platform permits. If the file is already online, reference its URL. If it sits on a local disk or lacks a URL, encode it as base64. When the document is large or will appear in many requests, small payloads come from uploading it with the Files API and passing its `file_id`.